An account, a region and a platform name are the three things Terraform must be told before it manages Claude Managed Agents on Amazon Bedrock. Not just any region will do, because it has to be an AWS region where Claude Managed Agents is available. In the Anthropic Terraform provider's block, the account goes in `aws_account_id` (for example `"123456789012"`), the region goes in `aws_region` (for example `"us-east-1"`), and the platform is written as `platform = "bedrock"`. None of the three can be left out.